**`--load-subscribe-wait` and the `fanout` block**

`--load-subscribe-wait` sets how many seconds subscribers get to catch up once an MCP Inspector notification fan-out run (`--load-subscribe`) has finished. The default is `2`, and a notification still absent when that period ends is recorded as missed. Results appear in the summary's `fanout` block, whose fields are `updates` (the number expected per subscriber), `delivered`, `missed`, `sessionsMissed`, `unexpected` and `deliveryMs`, plus two setup costs, `connectMs` and `subscribeMs`.